Someone typed "Recpetion kiosk" when setting up the project for a coworking space's front-desk assistant, and the typo now shows up in every screen share. The developer considers building a fresh project and moving the keys over just to fix two letters.

Claude Platform lets a workspace's name and color be changed in place. On the Workspaces page of the Claude Console (`platform.claude.com/settings/workspaces`):

1. Select the workspace from the list.
2. Open the **More actions** menu (three dots) and choose **Edit details**.
3. Correct the name, change the color if wanted, and save.

The exception is the default workspace that every organization has. It can't be renamed, archived or deleted, so had the kiosk assistant been running there, **Edit details** would be no way to label it "Reception kiosk". A project that needs its own name needs a workspace created by an organization admin.